**If my `foreach` over a Claude stream finishes in PHP without throwing, the reply is complete, right?**

No, a clean exit doesn't prove that. With Anthropic's PHP SDK, when the server closes the connection in mid-stream, the stream ends with no error at all. Track whether a `message_stop` event arrived, and treat the reply as cut off if it didn't.

A mid-stream drop can also throw, but the exception comes from your HTTP client and is not one of the SDK's classes. With Guzzle 7, a connection reset raises PHP's `\RuntimeException`. The SDK's broad `APIException` does not cover a dropped stream, so streaming code for the Claude API needs both safeguards: a handler for the HTTP client's exception and the `message_stop` check after the loop.